Reachable ground truth and gold derived from a model under comparison are two flaws checked for in an eval audit, a review of whether an eval comparing models, prompts or configurations on the Claude Platform can be trusted. The first means the system being tested can get at the expected answers. The second means the gold (reference) answers came from one of the models being compared. Both rank as high severity because each is likely to make the numbers actively misleading, and an audit report leads with findings of this kind.